# Side effects: what each Enterprise Frontier Safeguards step switches on or off

Three steps in setting up Enterprise Frontier Safeguards (EFS), in beta on Claude Platform, alter more than their names suggest.

The first is getting access for an organization. Its side effect is the Compliance API, which turns on for that organization. EFS itself remains off in every workspace until it is turned on for each one separately. There is no self-service way back: an organization that wants its access removed contacts its Anthropic account team.

The second is attaching a customer-managed key, an encryption key that an Organization Admin attaches in the Claude Console. This step is optional, and it is also permanent. Attaching the key turns off some features, so the list of what changes with a key deserves a read beforehand. It can also permanently turn on Access Transparency, the feature that records Anthropic personnel access to the data it covers.

The third is using customer-owned storage, a bucket in the customer's cloud account. It shares one effect with the key, since it too can permanently turn on Access Transparency. It also has a staffing consequence. Customer-owned storage needs Anthropic Human Review off, which leaves the review of Safety Cases to people at the customer's organization. The bucket can be changed later, or its use can be stopped, although a workspace that stops using its bucket comes off EFS. Each bucket should be planned for a single Anthropic organization.

Ranked from least to most reversible, the key can never be undone, access can't be undone without the account team, and storage can be partly undone.